On his first week as a junior marketer at a furniture retailer, Dmitri inherits a Claude setup that his predecessor used for Bing search work. He doesn't know what operations it can run, how to choose the right account, or how files fit in.

The Bing Webmaster Tools by Markifact plugin, from the Claude marketplace, includes a component for newcomers called `getting-started`. According to the listing, it teaches how to use the Markifact plugin to discover and run marketing operations, select connections and accounts, and work with files. It is meant for onboarding or for guidance on the plugin's workflow, which is Dmitri's situation. The Bing tasks themselves, such as checking search performance or submitting sitemaps, belong to the plugin's other component, `bing-webmaster`.